Lucía, who builds internal tooling at a publishing house, wants Terraform to look up an existing Claude workspace without managing it. She needs to know what she has to supply, and whether she can turn on a beta feature for this one lookup.

The `anthropic_beta_workspace` data source in the Anthropic Terraform provider (public beta) takes two arguments. `workspace_id`, a String holding the ID of the Workspace, is required. `betas`, a List of String, is optional; its values are sent in the `anthropic-beta` header in addition to whatever the provider's own `betas` setting contains.

```hcl
data "anthropic_beta_workspace" "editorial" {
  workspace_id = var.workspace_id
  betas        = ["efs-2026-10-01"]
}
```

Here Lucía adds `efs-2026-10-01`, the value Terraform needs in `betas` before it reads `inference_data_privacy`.